An official determination from an agency is something this Claude plugin does not supply, and its coverage is focused on one place, New York City. What it does provide is access to public records on a read-only basis. Those three points mark the scope stated in the marketplace listing for Akil — New York City.